**Troubleshooting Slack Searches with the slack-search Skill**

The slack-search skill in the partner-built Slack plugin (GitHub repository anthropics/knowledge-work-plugins) lists pitfalls and adjustments that address common search problems.

**Symptom: a query with `AND`, `OR`, `NOT` or parentheses does not behave as expected.** Those Boolean operators are not supported, and `()` cannot be used to group terms. Separate terms with spaces, which work as an implicit AND, and use `-` for exclusion.

**Symptom: a message posted moments ago is missing.** Search is not real-time, so messages from the last few seconds may not appear in results. The skill directs the agent to `slack_read_channel` for the most recent messages.

**Symptom: a conversation from a private channel or DM is missing.** The tool `slack_search_public` looks at public channels only, and it needs no user consent. Private channels, DMs and group DMs are reached through `slack_search_public_and_private`, which requires user consent.

**Symptom: there are too many results.** The recommended approach is to begin broadly, with a simple keyword or natural language question, and then narrow. Add filters such as `in:`, `from:` or a date range. The skill's text matching options include `"exact phrase"`, which matches an exact phrase, and `-word`, which drops messages containing that word.

**Symptom: there are too few results.** Remove filters and try synonyms or related terms.

**Symptom: a wildcard is too short.** The form `wild*` performs wildcard matching, and it needs at least 3 characters ahead of the `*`.